A trainer preparing new help-desk hires at a travel booking site wants to show them how to point something out briefly on a customer's screen without leaving marks behind. According to the zoom-cobrowse-sdk skill in the partner-built Zoom plugin (anthropics/knowledge-work-plugins), the Zoom Cobrowse SDK has a vanishing pen whose marks disappear after 4 seconds, which suits a quick gesture. For marks that should stay, there is the regular pen, which is persistent. The rest of the annotation tools are a rectangle, a color picker, an eraser and undo/redo. The trainer can teach hires to box a button with the rectangle, choose a color with the picker and remove a stray line with the eraser or undo. Agents can draw when the site's settings include `allowAgentAnnotation: true`.